A tool whose name follows the Model Context Protocol (MCP) format should be accepted by any name check that an MCP client performs. Developers of clients, including those building on the Python MCP tutorial client, may validate the names of the tools that a server lists, but the check should not reject a conforming name. The standard to validate against is the tool name format specified by MCP.